**Q: I worry about quotations in my briefs not matching what the court really wrote. Is there anything in the Descrybe plugin that helps Claude check a quote?**

There is a tool named `verify_quote`. The Descrybe Connector, part of the Descrybe Legal Engine plugin in the Claude marketplace, can "verify quoted language against known cases," in the words of its listing. Note the scope in that phrase: the check is made against known cases. The same connector, which gives Claude legal research tools for U.S. primary law, can also search cases by exact wording and retrieve focused opinion passages.